A graduate student in linguistics has an MCP server that searches her own corpus files. It only ever needs to run on her machine, launched as a subprocess, and she would like the simplest way to start it.

Her project depends on v1 of `@modelcontextprotocol/sdk`, the version covered by the Node/TypeScript guide in the mcp-builder skill of Anthropic's anthropics/skills repository. That guide is only for existing v1 projects and points new servers to its v2 counterpart. For local integrations it uses the stdio transport, which it lists as the fit for command-line tools, local development and subprocess integration.

```typescript
import { StdioServerTransport } from "@modelcontextprotocol/sdk/server/stdio.js";

const transport = new StdioServerTransport();
await server.connect(transport);
```

She imports `StdioServerTransport` from `@modelcontextprotocol/sdk/server/stdio.js`, creates it with no arguments, and awaits `server.connect(transport)`, where `server` is her `McpServer` instance.